**Blockchain accounting in Claude Code**

Blockchain accounting workflows, ledger management and transaction analysis are the three kinds of work covered by one entry in the Claude plugin marketplace. That entry is for use with Claude Code and is named the TRES Finance Plugin. By its own description, no official TRES Finance plugin for Claude Code came before it.